# Worked example: tracing one prompt through Claude Cowork's OpenTelemetry events

An operations engineer at an organization on the Enterprise plan (Team works the same way) wants to know why one Claude Cowork request was slow. Cowork already exports OpenTelemetry events to the company's collector, and content capture, the optional setting that adds content to events, does not include tool details.

**Step 1: gather the events.** She filters on `prompt.id`. Every event triggered by a single user prompt shares this attribute, so the filter returns everything Claude did in response to that input.

**Step 2: read the tool calls.** Each tool or MCP call lists the tool name, whether it succeeded, and its execution time. One call failed. Its parameters and error message are absent because those need tool details, as do the MCP server and tool names for MCP tools.

**Step 3: check approvals.** For each tool action, the events show whether the user approved it, the user rejected it, or it started automatically under existing permissions.

**Step 4: examine API requests.** Each request reports its model, token counts, estimated cost, duration, and any errors returned, so she can compare time spent in requests with time spent in tools.

**Step 5: look at files, skills, and plugins.** She sees the folder that the user connected to the session, but not the individual file paths that Claude read, modified, or touched. A plugin that doesn't come from Anthropic appears under a placeholder name. With tool details captured, the file paths would be present, including files reached through MCPs, and the placeholder would not be used.